**`model`: default for new and running sessions**

`model` names the default model in Claude Tag, and it covers sessions that are already running along with new ones. C#, Go and claude.ai all write it as `Model`. The Claude Tag API (beta, Claude Enterprise only) takes a model ID or a model line, up to 128 characters, that the organization can use with Claude Tag:

```json
{"settings": {"model": "opus"}}
```

Left unset at every level, it's `null`, which means the product's default model.